**Q: Before touching any prompt in my Claude-powered app, what needs to exist on disk?**

A baseline. Hill-climbing compares each later round with a starting point, so first run the unmodified app across the full eval set, at the number of reps (repeats per prompt) that you chose. Record the result in `baseline/` and in `_state.json`. Store an environment fingerprint with it, covering five items:

- the repo commit
- the lockfile hash
- local patches or stubs
- disabled tools
- the model id

If cost matters and your reps and split push the total above the agreed spending ceiling, raise that with the user before this run starts.